The example text on participant replacement in Section 7.2 of the NIH/FDA clinical trial protocol template, part of Anthropic's clinical-trial-protocol skill, separates two groups. Subjects who sign the informed consent form and are randomized but do not receive the study intervention may be replaced. For subjects who consent, are randomized, receive the intervention and subsequently withdraw or are withdrawn or discontinued, the text offers the choice <will> or <will not> be replaced, which the protocol author fills in.